**Mounting a public GitHub repository without a token in Managed Agents (PHP)**

A public GitHub repository can be mounted in a Managed Agents session with the `authorization_token` left out, a capability that PHP developers received on 2026-09-10. Two other items arrived alongside it: a web_fetch tool error code named `content_too_large`, and auto mode tool permissions for Managed Agents. They were all part of Anthropic PHP SDK version 0.48.0.